An Android developer runs her build through Claude Code and sees that Claude received only the first bit of the log and a path to a file. She suspects the rest was lost.

Nothing is missing. Claude Code limits how many characters of a successful Bash or PowerShell command's output reach Claude inline. Once output passes that limit, Claude Code saves it to a file and gives Claude a short preview together with the file's path.

The limit is the setting `bashOutputMaxChars`, which requires Claude Code v2.1.261 or later. It works in any settings file: user, project, local or managed. To give her whole team a different limit, she can add it to the project's `.claude/settings.json`:

```json
{
  "bashOutputMaxChars": 100000
}
```

Without the key, Claude receives up to 30,000 characters inline.